Code that traces a setting's origin in the Claude Tag API (beta, Claude Enterprise only) finds the ID in a different field depending on the origin. A value from the channel itself has `slack_channel_id` under type `slack_channel`. One from a code channel's parent, the channel it was started from, has that same field under `slack_parent_channel`. Workspace values and settings stored on the Enterprise Grid have `slack_workspace_id` under `slack_workspace`. A value from the same channel in another Grid workspace has `slack`, containing Slack's `workspace_id` and `channel_id`, under `slack_grid_channel`.